**Q: I keep seeing Genspark listed among companies that build on Claude. What does it actually make?**

Genspark is an AI workspace aimed at non-technical knowledge workers. A user writes one prompt, and the product turns it into slides, spreadsheets, documents, design posters or websites. The core of the product is what Genspark calls the Super Agent, which uses Claude to coordinate more than 150 specialized tools in response to whatever the user asks for. Anthropic's customer story about Genspark describes the Super Agent architecture as orchestrating those 150+ tools end-to-end, so a single request from the user leads to a finished piece of work such as a deck or a spreadsheet.